EvolutionaryScale describes its work as building next-generation AI systems to model the living world. In a statement on Anthropic's Claude for Life Science Teams page, the company says Anthropic's frontier models accelerate its ability to reason about complex biological data and to translate that data into scientific insight, helping it push the boundaries of life science discovery.